# True or false? Four claims about credentials and Agent Skills on Claude Platform

`ant` is the Claude Platform command-line tool, and `ant auth login` is its browser-based sign-in. Agent Skills are packages of specialized expertise that extend Claude.

**"After `ant auth login`, my code always runs with the signed-in credentials."**
False. The Claude SDK and the CLI pick up the sign-in automatically only while `ANTHROPIC_API_KEY` is unset. When that environment variable has a value, it takes priority over the sign-in.

**"Exporting my API key once is enough for every future terminal."**
False. The command below sets the key for the current shell session and no further:

```bash
export ANTHROPIC_API_KEY="sk-ant-..."
```

Inside that session nothing else is required, since the SDK and `ant` both read the variable on their own. An API key is the alternative to signing in with the CLI, and it has to be created before it can be exported.

**"The CLI sign-in is the right choice for my CI pipeline as well."**
False. CLI sign-in is recommended for local development. For code that runs in CI, or on a server with an identity provider, set up Workload Identity Federation instead.

**"Claude learns that a Skill exists before it reads that Skill's instructions."**
True. This is the first level of progressive disclosure. At startup Claude loads only metadata, which is each Skill's name and description, and uses it to determine what is available. The Skills API exposes that same metadata to developers, while the full instructions stay unloaded at this stage.